**Q: I'm reading the code of the Slack Managed Agents quickstart. Which files handle the incoming side, from Slack's request up to starting the agent?**

Three files in `managed-agents/slack` of anthropics/claude-quickstarts cover that path. `src/main.ts` holds the Bun server and its routes. `src/slack-events.ts` deals with what Slack sends: it verifies the Slack signature, handles `url_verification`, and does a fire-and-forget kickoff, meaning it starts the work without waiting for the result. `src/agent.ts` talks to Claude Managed Agents. It calls `sessions.create` and sends a `user.message`, with routing metadata. That metadata consists of `slack_channel` and `slack_thread_ts`, which the bridge later reads to post the reply in-thread.